**Does the supplier quote skill in Claude for Manufacturing ever refuse to continue, or does it just flag problems?**

It does both. The `supplier-quote-request` skill, part of the Claude for Manufacturing plugin in the anthropics/claude-plugins-official repository, spends most of its effort assembling a quote package for suppliers and reporting what is missing. Two conditions are treated differently and are called hard stops: a revision mismatch on the drawing, and restricted technical data. These two block the work. The skill's reference file, `hard-stops.md`, puts it firmly: they "**block**, and no amount of user insistence converts them into a warning." The plugin's README describes it as a reference implementation that is not actively maintained and is provided as is, without warranty.